**Seeing why a structured output failed to parse in Ruby**

A hash of the form `{error: "error message"}` is what the Anthropic Ruby SDK stores on a text block when Claude's structured output could not be parsed. On success, the same spot holds the parsed model instance, so check which of the two you received before using it. Both are read at the content block level, from a message requested with `output_config`, through the method `TextBlock#parsed`.

```ruby
# message was created with output_config: {format: MyModel}
message.content.grep(Anthropic::Models::TextBlock).last.parsed
# => the model instance, or {error: "error message"} if parsing failed
```